**I emit `sshHostAllowlist` from our policy helper, and Claude Desktop acts like it isn't there. Why?**

Claude Desktop never sees it. For the keys that only Claude Desktop uses, such as `sshHostAllowlist` and `disableDesktopLocalSessions`, the app reads its values without running the `policyHelper` executable that computes Claude Code's managed settings. A key that exists only in the helper's output therefore counts as unset for Claude Desktop.

The fix is to move those keys out of the helper. Put them in the MDM policy or managed settings file that names the helper, alongside the `policyHelper` entry, and Claude Desktop will read them from there.